**Docker Engine and the Compose plugin for self-hosted Claude Managed Agents**

Docker Engine, in its latest version and with the Compose plugin, is the base requirement for the self-hosted Claude Managed Agents Compose stack. The plugin is invoked as `docker compose`, and the older `docker-compose` is not what the stack calls for. Two more tools belong on the machine where Docker runs: `openssl` and the `ant` CLI. Network access is needed on first start, since the first build pulls from Docker Hub, the Alpine package repositories and GitHub releases.